**`upstream.allowed_ips` and `upstream.disable_ip_validation`**

Both fields belong to the MCP Gateway configuration in MCP Tunnels, the private beta feature that connects Claude to private-network MCP servers. `upstream.allowed_ips` lists the CIDR ranges that the gateway may connect to, and its default is the RFC 1918 private ranges. `upstream.disable_ip_validation` turns IP validation off entirely and defaults to `false`. IP validation is the gateway's protection against SSRF (request forgery), and the recommended practice is the smallest ranges that cover the MCP servers.

```yaml
upstream:
  allowed_ips:
    - 10.0.0.0/8
```